`allowedHttpHookUrls` and `httpHookAllowedEnvVars` are allowlists in Claude Code managed settings, which an organization deploys to developer machines. The first lists URLs for HTTP hooks, and the second names variables interpolated into headers. On Claude Code v2.1.267 or later, an invalid value becomes an empty managed allowlist until fixed, and a single invalid entry is stripped while the rest is enforced. Earlier versions drop the whole key when its value or any entry is invalid. Both keys merge across settings files, so entries in user, project, or local settings still apply while the managed list is empty.